**Q: Our buyer is still mulling over the bids, but I need to get my estimate moving. Can I use one of the supplier bids now in Claude for Manufacturing, before anyone has picked a winner?**

You can use it, but under a different label. The `supplier-quote-request` skill in the Claude for Manufacturing plugin says that a bid with no selection record is not a sourced line. A selection record is written only when the buyer states a decision, after the comparison was on screen, naming a supplier on it. If the estimator wants the bid used before the buyer decides, it is cited as "a supplier quote, not awarded". Only an awarded bid, in an event triggered by a quote, flows to the `quote-build` skill as a sourced outside-processing line.